**Q: We host an internal package mirror. Can Claude Science install from it, and which app version do we need?**

In the virtual machine on your own computer, Claude can install Python and conda packages from your organization's mirror. The baseline is Claude desktop app version 19.9903.1 or later.

Use version 19.28495 or later if either of these applies:

- The mirror's name ends in `.lan`, `.internal`, `.local`, or `.home.arpa`.
- The mirror's name points to a private network address.

HIPAA organizations are an exception, because Claude doesn't use the mirror in the virtual machine there. In those organizations, when **Domain allowlist** is set to **Package managers only**, packages in the virtual machine come from public sites such as PyPI.